`BetaBase64PDFBlockParam` and `READ_MAX_BYTES` both go by new names in the `anthropic` Python SDK 1.x. These are pure renames, yet they break imports and every other reference to the old spelling.

| 0.x name | 1.x name |
|---|---|
| `anthropic.types.beta.BetaBase64PDFBlockParam` | `anthropic.types.beta.BetaRequestDocumentBlockParam` |
| `anthropic.lib.tools.agent_toolset.READ_MAX_BYTES` | `anthropic.lib.tools.agent_toolset.DEFAULT_MAX_FILE_BYTES` |

Each name stays in its original module, and the new block type is identical to the one it replaces.